**Q: Microsoft warns that deleting individual manifest files can break every add-in. How does that square with the Claude for Office plugin removing just one?**

The warning concerns a different cache. Add-ins centrally deployed through Admin Center are cached on Windows in `%LOCALAPPDATA%\Microsoft\Office\16.0\Wef\<guid>\…`, under opaque hashes rather than add-in ID. That cache is where Microsoft's statement applies: "deleting individual manifest files can cause all add-ins to stop loading." Sideloaded entries are separate, and the `debug` command of the claude-for-msft-365-install plugin calls deleting those by ID safe. Because the central cache's filenames aren't mapped to IDs, the plugin's `clear-addin-cache` scripts deliberately leave it alone. For a stale centrally deployed update, the command prefers waiting out the service TTL or redeploying with a fresh `<Id>` over deleting by hand.